**The streaming idle watchdog in Claude Code**

The streaming idle watchdog aborts and retries when a response stream produces no events for 5 minutes. Claude Code 2.1.196 turned it on by default for all providers. To disable it, set this environment variable:

```
CLAUDE_ENABLE_STREAM_WATCHDOG=0
```

With no such setting, the watchdog is active regardless of which provider is in use.